**"Claude Tag has been turned off for your Claude organization" keeps appearing**

When this Slack reply persists, check which Claude organization the workspace is paired to. A company with more than one, for example a trial organization alongside the main one, may have paired the wrong one. An Owner in the wrong organization can revoke the pairing so the workspace can be paired correctly. Revoking deletes the workspace's Claude data, and that can't be undone. If the right organization has **Enable Claude Tag in Slack** on and the message remains, contact your account team to confirm Claude Tag is enabled for it.